**Q: Minimum fields for an MCP client metadata document?**

Three properties are required: `client_id`, `client_name` and `redirect_uris`. A Client ID Metadata Document is the JSON file that an MCP client hosts at the HTTPS URL it uses as its identifier, and the MCP authorization specification (version 2026-07-28) says it MUST include at least those three. The client MUST also ensure that the `client_id` value matches the document's URL exactly. A document hosted at `https://app.example.com/oauth/client-metadata.json` would therefore contain at least:

```json
{
  "client_id": "https://app.example.com/oauth/client-metadata.json",
  "client_name": "Example MCP Client",
  "redirect_uris": ["http://localhost:3000/callback"]
}
```